**Five mistaken assumptions about self-hosted Managed Agents workers**

Claude Managed Agents (beta) lets your own worker process claim sessions from a queue and run their tools. A session can also have memory stores, whose files the worker mounts locally and syncs. Each assumption below is wrong.

**"A clean shutdown syncs everything, including deletions."** A worker canceled mid-session shuts the session down before exiting, uploads new and changed files, and removes the store directories. Deletions are not sent. A memory that the agent deleted therefore survives in the store, unless an earlier sync had already removed it there.

**"The SDK worker handles Ctrl+C and SIGTERM for me."** `EnvironmentWorker` installs no signal handlers. If it is its own process, you write a handler that cancels it. If it lives inside a webhook server, you cancel it from that server's shutdown hook and leave the server's signals to the server.

**"An unclaimed session will fail and tell me."** It waits. A session that stays queued means that no worker is claiming work, so read `workers_polling` and `depth` from `GET /v1/environments/{environment_id}/work/stats`.

**"A mount failure produces an error event."** The session emits none and stays idle. The worker records the failure in its log and fails the work item.

**"All memory problems reach the agent."** A failed sync goes only to the worker's log, and the session is never told. A write refused by a read-only store is different: the agent receives a tool error.